A Claude Enterprise member who no longer sees the button for requesting more usage in claude.ai may have had a recent request declined. The button stays hidden for 30 days from the moment the request was resolved, a time recorded in the `resolved_at` field. During those 30 days an admin can still increase that member's usage credit spend limit directly. In the Claude Enterprise Admin API, which is in public beta for Enterprise plans with usage credits enabled, the declined spend limit increase request carries the status `denied`.